**Troubleshooting: a tester cannot link to a Linked billing app and the app receives `access_denied`**

*Applies to:* Linked billing apps in the Claude Platform OAuth beta that are not yet live. Linked billing lets someone link an organization to your app so that Anthropic charges it for the Claude API requests you bill to it.

*Symptom:* A colleague reaches the approval page and is refused. When they return to your app, the app receives `access_denied`.

*Cause:* Until the app goes live, its **Who can link** setting shows **Test users only**, and you cannot switch it. The approval page turns away anyone missing from the app's **Test users** list.

*Checks:*

- **Right app?** Lists are kept per app. Being a test user on one of your apps gives a person no access to another.
- **Exact address?** The entry must equal the email address of the person's Claude account. Capitalization makes no difference, but an entry of `name@example.com` does not cover an account registered as `name+test@example.com`.
- **Room on the list?** It holds up to 10 people.
- **All steps done?** Adding someone ends with a save. Open the app from the OAuth apps page in the Claude Console, find **Test users** under **Who can link** on the **Settings** tab, enter the address, click **Add**, and then click **Save changes**.

*If the person is a real customer:* The test list is for the testing stage, which is where each new app starts. To let customers link, prove your domain and publish the app, after which Anthropic reviews it. Apps from organizations that Anthropic invoices for API usage skip that review.